`does not support tool types: computer_20251124` is a 400 error about the older computer tool, and its reach varies by model and platform. It is returned for Claude Opus 5.6 and Claude Sonnet 5.6. For Claude Opus 5.5 it appears on the Claude API. For Claude Fable 5.2 and Claude Mythos 5.2 it appears everywhere except Amazon Bedrock. The fix in each of these cases is the `computer_toolset_20260801` tool type.